# How to send Claude Mythos Preview a thinking budget in Python

A thinking budget is the `budget_tokens` value of extended thinking, a legacy feature that tells the model roughly how many tokens to reason with before answering. The feature is deprecated overall, so prefer adaptive thinking on any model that accepts both.

**Step 1: use the Claude API.** Only the Messages API on the Claude API lists Claude Mythos Preview for extended thinking. The model is missing from the lists of Amazon Bedrock (bedrock-runtime), Claude Platform on AWS, both Google Cloud offerings (Anthropic managed and Google managed) and Microsoft Foundry hosted on Anthropic. Those five share the same four entries: Claude Opus 4.5 and Claude Haiku 4.5 as available, Claude Opus 4.6 and Claude Sonnet 4.6 as deprecated. The Claude API takes those four, with the same statuses, and adds Claude Mythos Preview, which gives it the longest list. The other Amazon Bedrock offering and Microsoft Foundry hosted on Azure list only Claude Haiku 4.5.

**Step 2: confirm the status.** Claude Mythos Preview is labeled "Available", alongside Claude Opus 4.5 and Claude Haiku 4.5. The "Deprecated" label belongs to Claude Opus 4.6 and Claude Sonnet 4.6.

**Step 3: send the request** with the Python SDK. The budget must be at least 1,024 tokens and below `max_tokens`.

```python
import anthropic

client = anthropic.Anthropic()

response = client.messages.create(
    model="claude-mythos-preview",
    max_tokens=16000,
    thinking={"type": "enabled", "budget_tokens": 8000},
    messages=[{
        "role": "user",
        "content": "Two trains leave 300 km apart at 70 and 80 km/h, heading toward each other. When do they meet?",
    }],
)

for block in response.content:
    if block.type == "text":
        print(block.text)
```

The 8,000 tokens are a target, and only `max_tokens` is a hard limit.